Client-side fallback and server-side fallback both respond to a request that a safety classifier, found on some Claude models, has refused. They differ in who performs the retry. Client-side fallback is middleware in the Anthropic SDKs, and it retries on the fallback models that you list. Server-side fallback is carried out by the Claude API, which retries on a fallback model within the same call and returns one response.